At a live auction site, lot descriptions must be rewritten in the moments before bidding opens, and staff sit waiting while the text streams in. The operator would gladly pay more for speed.

Claude's fast mode is built for that trade: up to 2.5x higher output tokens per second at premium pricing. Prices per million tokens are:

| Model | Input | Output |
| --- | --- | --- |
| Claude Fable 5.2, Claude Mythos 5.2 | $16 | $80 |
| Claude Opus 5.6, Claude Opus 5.5 | $8 | $40 |
| Claude Opus 5 (research preview) | $10 | $50 |

These rates hold across the full context window, including requests over 200k input tokens, so attaching a huge consignment catalog doesn't raise the per-token price. Fast mode is not available with the Batch API, platform availability varies by model, and Claude Mythos 5.2 has limited access.